Microsoft Foundry users can call Claude through the Messages API, the interface for direct model prompting. Foundry has no separate support terms for it. A single entry, Available for all models, covers Microsoft Foundry together with the Claude API, the three AWS platforms (Amazon Bedrock, Amazon Bedrock (bedrock-runtime) and Claude Platform on AWS) and the Anthropic managed and Google managed versions of Claude Models on Google Cloud.